**If I connect Gusto for the monthly close, will each employee's pay show up in the packet?**

No. The month-end-prep skill in Anthropic's small-business plugin uses totals only, and it says no per-person data enters the close packet. From Gusto or QuickBooks Payroll it takes the payroll actually run: gross pay, employer taxes, net pay and contractor payments, each as a total for the month. Step 5a of the skill then reconciles the ledger's payroll expense against what was paid rather than what was planned. With a payroll connector in place, the packet's workbook gains a `Payroll` sheet showing those totals beside the ledger's payroll expense, with the delta. Without one, Claude skips Step 5a and the summary says "no payroll connector".